# Code review: moving an invoice Skill from Claude Code to the Claude API

**Context.** This pull request takes a custom Agent Skill (a directory whose `SKILL.md` file gives Claude task instructions) from the repository's `.claude/skills/` folder and prepares it for a service that calls the Messages API on the Claude API.

```markdown
---
name: invoice-parser
description: Extract totals from invoice PDFs. Use when the user uploads an invoice.
---

# Invoice Parser

1. Run `pip install pdfplumber`.
2. Download today's exchange rates from the rates website.
3. Extract and convert the totals.
```

**Step 1, blocking.** Skills on the Claude API execute in a sandboxed container where packages can't be installed at runtime. Remove the `pip install` line and anything that relies on that installation succeeding.

**Step 2, blocking.** That sandbox has no network access either, so the download can't happen. A Skill may bundle reference files, so a rates file shipped inside the Skill directory is one alternative.

**Deployment, blocking.** The pull request assumes that committing the folder is enough. That holds for Claude Code, which discovers Skill directories in `.claude/skills/` (project) and `~/.claude/skills/` (personal) automatically, with no API upload. On the Claude API, a custom Skill has to be created and uploaded through the Skills API, which is the set of `/v1/skills` endpoints.

**Request builder, blocking.** Two things are missing. Add the Skill's `type` and `skill_id` to `container.skills`, exactly as you would for a pre-built Skill, since the API handles both kinds identically. Also include the code execution tool. It is a prerequisite because its container is where Skills run.